**Q: Am I right that Bluenote has an agent type that carries a whole process through several stages without much hand-holding?**

Yes, those are Bluenote's multi-step workflow agents, one of three types of specialized agents that the company built using Claude for life sciences organizations. Anthropic's case study says they automate complex processes from start to finish. The work they handle includes analyses, assessments, and the generation of documents or forms, carried across multiple stages. The case study describes them as operating with minimal supervision while maintaining strict regulatory compliance.